Setting `inference_geo` to request US-only inference on Claude 4.6 and later models multiplies all token prices by 1.1. The multiplier covers input tokens, output tokens, prompt cache writes and prompt cache reads. Global routing is the default and keeps standard pricing. Claude Haiku 5.5 charges higher prices for prompts over 100,000 tokens, and the 1.1x factor applies to those higher prices as well. On Claude Opus 5.5, output at $20 per million tokens becomes $22 with `inference_geo: "us"`.